Rakuten had used Claude since March 2025, according to Anthropic's July 2026 article about the company. The uses fell into three areas: speeding up software development with Claude Code, standing up agents across its business functions, and powering AI features for millions of customers. Yusuke Kaji, Rakuten's General Manager of AI for Business, said the company chose to partner with Anthropic for its enterprise focus, leadership, and product taste.